**Q: We log about 40 work orders a day. Can Claude just tell me off the top of its head what Zapier will cost us?**

The build-connector skill's Zapier reference in Anthropic's Small Business plugin tells Claude never to quote Zapier pricing from memory, because Zapier changes tiers and allowances regularly. It estimates the bill, charged per task (roughly each action call that runs), in three parts:

1. **Volume:** calls per month from your own numbers. Forty work orders a day is about 1,200 a month.
2. **Tier:** current plans and task allowances, found at `zapier.com/pricing.md`.
3. **Overage:** what happens past the limit. Plans differ on whether calls pause or bill as overage, and a paused plan is silent.